**Two to four weeks before expanding**

Two to four weeks of watching usage and feedback should pass before a Claude Enterprise organization widens access in waves. That monitoring follows the start of a pilot with one role or in a sandbox organization, which begins only once egress, connector, sharing, and Computer access settings have been checked. Earlier still, IT, security, and procurement review two components, namely Claude chat and Cowork in the cloud. Review, pilot, and expand make up the recommended rollout for Chat and Cowork unified, the unified Claude experience.